**Picking a key from the set.** *The `jwks_uri` for Sign in with Claude gave me a list of keys. I match on `kid` alone and throw an error straight away if it's missing. Good enough?*

Two corrections. First, match on both header fields: the right key has the same `kid` (the key's name) and the same `alg` (the signing algorithm) as the ID token's header. Second, don't reject on the first miss. The keys rotate, so your fetched copy can be out of date; fetch the keys again from the `jwks_uri` in the discovery document and repeat the lookup. If no key matches after that second fetch, reject the ID token. Sign in with Claude is a Beta Service whose behavior can change.